**Verdicts on a tool call frame in Inference hooks**

A tool call frame is an Inference hooks request (Claude Enterprise organizations only) in which Anthropic asks your AI security server, the HTTPS service that returns verdicts, whether the tool calls in a response may run. It takes the same verdict body and rules as a prompt frame. With `allow`, the tool calls run and the response continues. With `deny`, all of them are stopped and the response ends with the same error as a denied prompt, including your `deny_reason`. Text delivered before the first tool call is not taken back.